After Claude summarizes a supplier's price changes, a restaurant manager named Hye-jin reads the summary twice and decides that it sounds right. She wonders whether rereading is what other people mean when they say they check an AI's answer.

"Anthropic Education Report: How people check Claude's work" speaks to this. Anthropic asked 129 Claude Academy participants about discernment, one of the four Ds of the AI Fluency framework, and the report finds that checking Claude's work usually means verifying it against something external. For Hye-jin, the equivalent step is to put the summary beside the supplier's original price sheet and compare the figures. The report is listed in Claude Academy's "Collaborating with AI" collection.